**Even an Owner may see it everywhere**

An Owner opens the Security posture page in claude.ai and finds the same notice on all attestations, including those that never had a comment. Clearing one of them might leave the notice on every attestation, while permanently deleting whatever comment the cleared one held. A notice that spreads this way, independent of role, is the message "This attestation may have a comment that couldn't be loaded."